A retired accountant who follows crypto as a pastime keeps a careful eye on his data spending. Looking through the tools of the analytics add-on he uses with Claude, he spots a few that seem to concern comments and opinions. He wonders whether using them would cost anything or put his holdings at risk.

These are the feedback tools of the Nansen plugin for Claude, and there are three: `get_feedback_preferences`, `get_feedback` and `submit_feedback`. The plugin's listing in the Claude marketplace states that all three are free and that they cannot trade or move funds. That settles both of his worries. They differ from the plugin's 13 data tools, such as `token_info` and `address_portfolio`, which are read-only and use Nansen API credits. His spending therefore comes from the data tools, while the feedback tools are free.